# Prompt checks and file checks side by side in Inference hooks

Inference hooks give Claude Enterprise organizations two kinds of inspection through their AI security server, which answers allow or deny. Prompt checks are active by default once enforcement starts, while file checks (beta) are opt-in.

| | Prompt checks | File checks (beta) |
| --- | --- | --- |
| Main switch | **Check prompts and tool calls** | **Check files** |
| State in a new configuration | On | Off |
| Companion switch | **Validate tool calls**, on | **Send file content**, off |
| Timeout field | **Prompt verdict timeout (ms)** | **File verdict timeout (ms)** |
| Range | 1 to 10,000ms | 1 to 10,000ms |
| Default | 5,000ms | 10,000ms |
| Editable with the main switch off | Yes | Yes |

Both budgets measure the complete exchange, and the file budget includes sending the frame that describes the file. A verdict that misses its budget counts as an unreachable server, and **Mode** governs the outcome. At the first endpoint save, **Mode** is **Allow the request**. For prompts, choose the lowest timeout the server can reliably meet. None of these switches sends anything until **Enforce verdicts** is on.

A new timeout takes effect through **Save changes**. The file timeout and **Largest file size (MB)** also save on Enter, and **Discard** abandons an edit to either.

The two sides meet in one place. **Test connection** sends only a test prompt, and so do the recovery checks that run after the circuit breaker trips. Both use the prompt timeout, which is why that field stays editable. A server dedicated to files must therefore answer prompts as well. If it ignores the recovery prompt, the breaker stays tripped until **Enforce verdicts** is turned back on.